**We gave one group of members its own installation setting for a plugin. Could that be why adding it to a Claude Tag Bundle now fails?**

Yes. If any group of members has its own installation setting for a plugin, Update Bundle Plugins refuses to add it and returns `400` with `plugin_not_available`.

Two other causes produce the same error and are worth ruling out. Content scanning may be withholding the plugin, or your organization may have turned skills off in claude.ai. The skills condition has one exemption: plugins that Anthropic publishes for Claude Tag. If you clear the group setting to get past the error, be aware that this can make the plugin available to more members. All of this concerns the beta Claude Tag API for Claude Enterprise organizations.